To recover long text that Claude sent to a connector by way of a file, as it can in some organizations, read the end of the tool result in the remote session transcript from the Compliance API (Claude Enterprise only). Each piece of text follows a line reading `[Text from file sha256:<hash>:<path>]`, with one entry per reference. The matching `tool_use` block does not hold the text; its `input` holds the placeholder `sha256:<hash>:<path>`.